**Reusing saved conversations across accounts**

Two teams have separate, unlinked Claude Platform accounts, and one wants to replay transcripts that the other generated with `claude-haiku-5-5`. One kind of content in those transcripts will not carry over: the blocks that hold the model's thinking. Had the accounts been linked, or had the original account done the replay, those blocks would work. The restriction applies to the thinking blocks of Claude Haiku 5.5, which function only in the producing account or one linked to it.